**Q: In most of my Ruby workers, any error event is fatal and I stop processing. A reviewer flagged that habit in my Claude Managed Agents stream handler. Why would it be wrong there?**

A: Your reviewer is right. In a Managed Agents session (beta, Ruby SDK), work can stay open after a `:"session.error"` event, so breaking there can leave you blind to what follows. Log the error and keep streaming. Break on `:"session.status_terminated"` instead.

```ruby
client.beta.sessions.events.stream_events(session.id).each do |event|
  case event.type
  in :"session.error"
    puts "[Error: #{event.error&.message || "unknown"}]"
  in :"session.status_terminated"
    break
  in :"session.status_idle"
    break unless event.stop_reason.type == :requires_action
  else
    # ignore other event types
  end
end
```

The expression `event.error&.message || "unknown"` prints a fallback when no message is available.